GPQA Diamond is one of the benchmarks on which Anthropic compared Claude models by accuracy and by cost per correct answer. Claude Haiku 5.5, at its default `medium` effort, reached 85% accuracy. Claude Opus 5.5 and Claude Sonnet 5.5 each reached 91%. Haiku 5.5's cost per correct answer was about a twentieth of Opus 5.5's and about a tenth of Sonnet 5.5's.